If a Claude Desktop ADMX template or Profile Manifest must cover devices that use Anthropic's models through claude.ai, it has to come from **Developer → Export Configuration Template…**, where **Standard Claude Desktop** can be selected. When only third-party settings are needed, for devices on the organization's own inference provider, there is a second place to get both template formats: the **Export** menu of the app's configuration window.